Priya is renovating her kitchen. Contractor quotes sit in several OneDrive folders, negotiations are buried in her Outlook.com email, and site visits fill her calendar. She has been downloading each quote and uploading it to Claude.

Connecting her personal Microsoft account through Claude's Microsoft 365 connector, an option on Free, Pro, Max and Ultra plans, removes that chore. In OneDrive, Claude can analyze files without manual upload, consolidate information from different locations and analyze trends across documents. In Outlook email, it can search threads and access message content and metadata, filtering by date, sender, subject and other criteria. In Outlook Calendar, it can review attendee information and content and analyze scheduling patterns.

She simply asks, "Compare the cabinet quotes in my OneDrive and find what the electrician emailed in March." Claude detects which tools it needs and retrieves the content.